# Questions and Answers: Long Claims Files and Model Tiers at DXC

DXC Technology supplies core systems to insurers and runs Claude inside Assure, its orchestration platform. The answers draw on Anthropic's customer case study, which reports DXC's own testing and doesn't identify the Claude model versions involved.

**Does every task in Assure use the same model?**
No. DXC spreads work across model tiers. Lighter tiers take simple triage, while a frontier model receives a hundred-page claim.

**Why did file length matter when DXC compared models?**
Commercial claims files can reach hundreds of pages. In DXC's testing Claude kept hold of the context. Other models, said Bill Pieroni, DXC's Global AI, Strategy & Growth Executive, "just lost the thread."

**What else did DXC's testing show?**
DXC reported three more findings. On complex logic, first-pass correctness was, in Pieroni's words, "far better from the onset," and Claude avoided the retry loops that other models needed. Instruction adherence held on a ten-case demo that DXC ran. Explanations arrived in a form a compliance officer could sign off on without a translator.

**Who at DXC uses the Claude-powered capabilities?**
At the time of the case study, the users numbered in the thousands, out of 14,000 employees in DXC's insurance business.

**Who builds them, and with what tool?**
DXC's field development engineers do the building, and they use Claude Code.